**I'm building a sliding-window trimmer for Claude chat history. What is it allowed to cut from the thinking blocks?**

The Claude API lets you leave out the thinking of earlier turns under two conditions. First, you must be outside a tool loop; while tool results are being returned, every thinking block of the turn in progress is required. Second, you can't remove a block that sits between two blocks that you keep. With thinking in turns 1, 2 and 3, dropping only turn 2's would leave such a gap.

Consecutive thinking blocks form a run, and your trimmer must handle a run as a unit. Shortening a block's text, changing the order or deleting part of the run gets a 400 error.